A failed sample size calculation does not stop protocol generation in Anthropic's clinical-trial-protocol skill. Claude is instructed to warn the user, report the error message, and borrow the enrollment target from the similar trials gathered in Phase 1 of the workflow. The warning must also say that the sample size requires biostatistician review and validation. The skill, which lives in the healthcare plugin of the anthropics/healthcare repository, calls this its pattern-based approach and defines it in the error handling for Step 4.